A streaming service deploys its Claude Enterprise MCP tunnel with the Helm chart and has the chart's egress policy, which limits outbound traffic, turned on. The existing MCP servers run as pods in the release's namespace. An engineer is now adding a playlist-analytics server and wants to avoid cutting off the ones that work.

With the egress policy on, the route alone isn't enough. The server also has to be added to `networkPolicy.egress.mcpServers`, which is a top-level chart value and doesn't sit under `gateway.config`.

The engineer finds that list empty. The existing servers have been relying on a default rule that allows all pods in the release's namespace, and the first entry in the list ends that rule. She adds the analytics server and all the other MCP servers in the same change, then applies it to the running stack.